**Claude Sonnet 5.5 pricing relative to Claude Sonnet 5**

Only one price separates Claude Sonnet 5.5 from Claude Sonnet 5 on the Claude Platform: cache reads, the prompt tokens that prompt caching serves from the cache. They cost half as much on Sonnet 5.5, at $0.10 USD per million tokens, and every other charge matches. Sonnet 5.5 launched with cache reads at $0.20 USD per million tokens. Cache-read prices differ by model, so neither figure applies to Claude models in general.